Anyone looking for a Claude model name in the Google Cloud (Google managed) token counting URL will not find one. The slot that follows `publishers/anthropic/models/` is filled by the operation itself:

```bash
.../locations/global/publishers/anthropic/models/count-tokens:rawPredict
```

To tell this beta endpoint, which measures a Message's tokens without creating the Message, which Claude model the count is for, put the ID inside the request body, for instance `"model": "claude-opus-5-5"`. The path says `count-tokens:rawPredict`, and the body's `model` field identifies the model.